Mei, who maintains build infrastructure for a game studio, wants to close the outbound rule to `github.com` on the machines that run her team's Claude Code sessions. Those machines are runners in a self-hosted environment (public beta, Team and Enterprise plans), with no self-hosted Agent Proxy.

Normally she can't close it. Runners need egress on port 443 or 22 to each git host their sessions use, such as `github.com` or a GitHub Enterprise host, for cloning and pushing.

Starting the runner with `--use-anthropic-git-proxy` changes this for `github.com`: its git traffic is routed through `api.anthropic.com`, so the direct path is no longer needed. Two exceptions apply. If Mei sets `--push-outcome-on-release`, or pushes from a `post-session` hook, the runner still needs the `github.com` path. The flag suits runners whose sessions keep all their repositories on github.com.